**Matching the original exactly can still be rejected**

A faithful copy of a refused Claude request is usually what redemption requires, but the model taking the retry may not accept every setting in it. When that happens, the API names the offending settings so that they can be deleted and the request sent again with the existing token. Other changes still risk a mismatch. In fallback credit (beta header `fallback-credit-2026-07-01`), the message that gives this instruction is `fallback_credit_token: {fields} must be omitted from the retry to redeem the token`.